A founder whose company sells recipe-costing software to restaurants keeps hearing that her prospective customers already work inside Claude. She wants them to find her product there.

Claude Marketplace is where people using Claude find connectors and plugins. According to Anthropic, an approved listing puts a product in front of those users across Claude's apps. Approval matters: a listing is submitted for review first. Members of Claude Startups, Anthropic's program for founders building on Claude, get hands-on help with both steps, building the listing and submitting it for review. Anthropic described this benefit in its October 6, 2026 expansion of the program under the heading "Reach Claude users."